**List project attachments as the source of current file IDs**

List project attachments is the Claude Enterprise Compliance API call that supplies a file's current ID, which matters for projects in the new projects experience (those with `is_coordinated` set to `true`). In these projects, every save gives the file a new ID, and requests using the earlier ID get a 404. That response doesn't show that the file was removed. Listing the attachments again yields the ID that works now.